**What problem the orchestrator pattern addresses**

The orchestrator pattern, in which a frontier model plans and cheap worker models read, is aimed at agent workloads with two unequal parts: a small amount of planning and judgment, and a large amount of mechanical reading. Web research is the extreme case. Verifying twenty facts against their authoritative sources pulls hundreds of thousands of tokens of web pages through a model. When that model bills at frontier rates, the reading dominates the total cost. On Claude Managed Agents (beta), the pattern moves that reading onto the cheaper workers.